`EmbeddedResource` carries the contents of a resource inside a prompt or tool call result in the Model Context Protocol (MCP), schema version 2026-07-28. It requires `type: "resource"` and a `resource` field, which is either `TextResourceContents` (with a `text` string) or `BlobResourceContents` (with a base64 `blob` string). `annotations` and `_meta` are optional. How best to render the embedded resource for the LLM and/or the user is up to the client.

```ts
interface EmbeddedResource {
  type: "resource";
  resource: TextResourceContents | BlobResourceContents;
  annotations?: Annotations;
  _meta?: MetaObject;
}
```